A data analyst sometimes wants the assistant in her team's channel to perform one risky operation, but she does not want it to keep that power afterward. Could she approve the step once and leave everything else unchanged?

Anthropic's article "Agent identity in Claude Tag" lists this as a future plan for Claude Tag's security offerings, under the name just-in-time credential grants. As Anthropic described it, a user could approve a single sensitive action in the moment without permanently widening the agent's scope, meaning the set of tools and data Claude can reach.

The article presented this as planned work, so she should not treat it as a feature that existed when it was written. In the model the article described as current, admins set what Claude can reach at the workspace level and override it per channel, with advice to extend access one deliberate grant at a time.